# Help desk answers: missing switches and unexpected times in Claude Desktop on 3P

Some user reports about Claude Desktop on 3P trace back to managed-configuration keys that an administrator set.

**"Commands that Claude runs in my chat use the wrong time."** Check `locationMetadataEnabled` ("Location metadata", boolean, since version 20.10192.0). When it is off, Claude isn't told the user's time zone, and commands run in a chat go by UTC. The same user's task or Code session on their own computer still uses that computer's clock, so the two can disagree.

**"I can't turn location metadata on."** Users have no way to enable it once the key is `false`. Any other state leaves it on, and each user may then opt out in **Settings → Privacy**. The data in question is the time zone only, and Claude is never given a city or region.

**"The `/loop` command is gone, and I can't schedule anything."** With `scheduledTasksEnabled` ("Allow scheduled tasks", boolean, since 2.110.0) off, sessions start without Claude Code's own scheduling tools, `/loop` among them. Scheduled tasks stop running, and creating new ones is closed to users and to Claude alike.

**"My computer went to sleep, and the keep-awake switch has disappeared."** The boolean `keepAwakeEnabled` ("Allow keep awake", since 2.7032.0) is what lets Claude keep the device awake. When it is off, Claude never prevents sleep, and its keep-awake switches are hidden.